To halt generation at a marker of your own choosing, give the Claude Messages API a list of strings, such as `stop_sequences=["END", "STOP"]` in the Python SDK. An application with several markers then needs two pieces of information: whether a marker ended the output, and which one did. The first comes from `stop_reason`, which equals `"stop_sequence"`, and the second from the field named `stop_sequence`:

```python
if response.stop_reason == "stop_sequence":
    fired = response.stop_sequence
    print(fired)
```